To record that an organization has accepted the risk on a security control, a person on the Security posture page in claude.ai attests with the value Accepted risk. The two alternatives are Completed and Failed. Whichever value is chosen, Anthropic stores it next to the control, the time of attesting, any end date and the attesting person's account. These items are known as the fields of the Security posture attestation, as distinct from its comment, which is the written answer saved with it.